One tool is all that the "Tools" list holds on the Claude marketplace page for Apify, the connector for extracting data from websites with scrapers, crawlers and automations from Apify Store. A reader checking which tools the Apify listing shows will find a single entry there, and its name is `readme`.